`GET /healthz` and `GET /readyz` are the endpoints on the health listener (`SELF_HOSTED_AGENT_PROXY_HEALTH_ADDR`) of Claude Code's self-hosted Agent Proxy. `/healthz` answers 200 while the process runs. `/readyz` answers 200 once Anthropic has accepted a heartbeat. How to act on a 503 from `/readyz` depends on the number of copies. With several copies of the proxy behind a load balancer, have the load balancer take out the copy that answers 503. With one copy, keep it in, because it keeps taking connections until shutdown.